**Which fields show what a telemetry destination exports and for which workspaces?**

*I inherited an OpenTelemetry destination in our Claude API organization. How do I tell what its trace settings are and whether it applies to all workspaces?*

Retrieve it with `GET /v1/organizations/telemetry_destinations/{destination_id}` (beta organization API) and read two objects in the response. The `traces` object carries four fields: `content_mode`, `enabled`, `endpoint_url` and `max_content_bytes`. Workspace coverage is in a separate object, `workspaces`. From the example response:

```json
"traces": {
  "content_mode": "metadata_only",
  "enabled": true,
  "endpoint_url": "endpoint_url",
  "max_content_bytes": 0
},
"workspaces": {
  "type": "all"
}
```

Here `"metadata_only"` and `{"type": "all"}` are example values, so check what your own destination returns.